**Briefing for authors of organization plugins in Claude Code**

An organization's plugins run in the `prepend` or `append` tier of Claude Code's plugin chain, above and below the `user` tier that holds plugins a person installs. The built-in sec-default mod shields such plugins from user hooks in several places.

**Loading.** Plugins in `prepend`, `append` and `builtin` always pass sec-default at `plugin.register`. A plugin that managed settings enable in `enabledPlugins` or list in `prependPlugins` or `appendPlugins`, or one marked `requiredByOrganization`, goes past the user tier, so personal mods cannot refuse or narrow it, while the organization's prepended and appended mods keep judging it. A refusal takes out the entire plugin.

**Runtime events.** A prepended or appended plugin's `ui.log` lines, `env.get` reads, `env.set` writes and `wasm.compile` compiles skip the user tier. No user hook rewrites or drops its logs or writes, answers its reads, or reads or replaces its WebAssembly. Other callers' events of these kinds pass, apart from `env.set` on pinned variables.

**Tools.** At `tool.list` and `tool.offer`, a registered tool whose `registeredBy` names a `prepend` or `append` plugin, or a plugin enabled by managed `enabledPlugins`, keeps the organization's listing under any name. A person's plugin cannot remove or reword it. A tool listed by name alone is attributed through `mcp__<plugin>__<tool>`.

**Version control.** `vcs.detect` and `vcs.diff` ask past the user tier first, so what the organization's tiers, the built-ins or the engine answer stands. Support for a system beside or inside Git has to come from an organization's plugin.